**Q: We compare Claude rate limits across a couple of organizations and have been matching model families on their name, like "Claude Sonnet 4.x". Is that safe long term?**

No. In the `GET /v1/organizations/rate_limits` response from the Claude API, a model group's `group.display_name`, such as `Claude Sonnet 4.x`, is meant for display only and may change. Match on `group.id` instead. For a group of type `model_group` (a family of models), it is an opaque identifier such as `rlg_01VPTCmyiu5ZLsWkcxYG2pY8` that is the same in every organization and never changes. Keep `display_name` for the labels people read. Avoid joining on the entry's own top-level `id` as well, since that value differs per organization.